After the account's outbound web identity federation flag is on, the workload still needs the right to request its own token from AWS STS. For Claude API access through Workload Identity Federation (WIF), that right is given to the IAM role under which the ECS task, Lambda function, or EC2 instance runs. A policy with a single `Allow` statement and a resource of `*` does it:

```json
{"Version": "2012-10-17", "Statement": [{"Effect": "Allow", "Action": ["sts:GetWebIdentityToken"], "Resource": "*"}]}
```

The one action it names is `sts:GetWebIdentityToken`.